Compliance API session coverage, available to Claude Enterprise organizations, has a different release status depending on the product. It is stable for Cowork sessions, both local (on users' machines) and remote (in the cloud), for Claude Code sessions, and for Claude for Microsoft 365 sessions. It is in beta for Claude Science, the Claude add-ins for Google Docs, Google Sheets and Google Slides, Claude in Chrome, Claude Tag, and the new projects experience.